**Refresh request for Claude sign-in timed out. Retry, or force a new login?**

Retry first, sending the same `refresh_token`. For signing in with Claude (beta), that's the correct move in three cases: no response arrived, the status was 429, or the status was a 5xx. If a `retry-after` header came back, wait that long or longer before trying again.

The retry can fail even so. Your first request may have completed on the server although you never saw the result, in which case the refresh token you hold has already been replaced. The retry then returns `invalid_grant`, and the person has to sign in again. This differs from the case where a response did give you a new refresh token: there, you must not resend the old one.